Fatima, a finance analyst, asks Claude Code to build a quarterly report through her company's HTTP MCP server. The job takes three minutes, yet the call fails after exactly one minute every time, even though she has read that tools may run for about 28 hours.

A second timer is responsible. For HTTP, SSE, and claude.ai connector MCP servers, each request times out after 60 seconds by default. Setting the `MCP_TOOL_TIMEOUT` environment variable, or that server's `timeout` field in `.mcp.json`, above 60000 milliseconds raises this per-request limit.

```bash
export MCP_TOOL_TIMEOUT="300000"
claude
```

The same variable is also the overall tool-execution timeout, which here becomes five minutes. A value of 60000 or lower does not raise anything: a lower value shortens the overall timeout and leaves the per-request limit at 60 seconds. Stdio and WebSocket servers have no per-request timer.